**Questions and answers: failure cases in the sample authentication tests**

These answers describe the pytest suite in the test-driven development example of Anthropic's guide "Scaling agentic coding across your organization".

*Does the suite test only successful flows?*
No. Alongside passing cases such as a good registration or login, it includes six failure cases: duplicate email, invalid email format and weak password when registering; unknown email and wrong password when logging in; and an expired JWT (JSON Web Token).

*Which exception does bad registration input raise?*
`ValidationError`. The email `"invalid-email"` is expected to produce a message containing "Invalid email format", and the password `"123"` one containing "Password must be at least 8 characters".

*Does the login error differ between an unknown email and a wrong password?*
Not in what the tests assert. Both cases expect `AuthenticationError`, and both check for the same words, "Invalid credentials".

*How is a freshly generated access token checked?*
The test calls `generate_access_token`, then runs `jwt.decode(token, "test_secret", algorithms=["HS256"])`. It asserts that the `user_id` claim matches, that `type` equals `'access'`, and that an `exp` (expiry) claim is present.

*How does a test produce an expired token without waiting?*
It builds one whose expiry lies one hour in the past:

```python
payload = {
    'user_id': 1,
    'type': 'access',
    'exp': datetime.utcnow() - timedelta(hours=1)
}
expired_token = jwt.encode(payload, "test_secret", algorithm="HS256")
result = auth_system.verify_token(expired_token)
assert result['valid'] == False
assert result['error'] == 'Token expired'
```

Unlike the registration and login failures, this case expects no exception. `verify_token` is expected to return a result that marks the token invalid.